Giving the session agent an MCP server in Claude Managed Agents (beta) also gives it, as things work today, to the agents that its dynamic workflow runs create. The same holds for the session agent's `tools`, whose permission policies stay in force, and for its skills. That the full set of `tools`, `mcp_servers` and skills passes along is current behavior without an API promise. These workflow-defined agents run on the session agent's model and take only their system prompt from the workflow.